**Giving tau2-bench an Anthropic API key**

Only one credential has to be filled in for tau2-bench in Anthropic's "Picking the Right Model" workshop: the Anthropic key. Entries for OpenAI, ElevenLabs, Deepgram and OpenRouter go unused in the workshop and can stay as they are. According to `TAU_BENCH_SETUP.md`, the real key takes the place of the `<your_key_here>` placeholder on the `ANTHROPIC_API_KEY=` line. That line lives in `.env`, which is made by running `cp .env.example .env`.